**What does "latency" actually mean for the Claude API, and is it all down to my code?**

*I keep seeing the word in performance discussions and I'm not sure what is being timed.*

For the Claude API, latency is the time the model takes to process your prompt and generate its output. Several factors can influence it: the size of the model, the complexity of the prompt, and the underlying infrastructure that supports both the model and the point where you interact with it.

Your code is therefore only part of the picture. You do control two of those factors directly, since you pick which Claude model handles the request and you write the prompt that it has to process.